**The build machine I was given has an older Go toolchain. Is that enough to install Anthropic's verifier for Access Transparency events?**

Only if it is Go 1.27 or newer. The tool is `axt-verify`, an open-source verifier that Anthropic publishes at github.com/anthropics/axt-verify. Once the toolchain is current, install it like this:

```bash
go install github.com/anthropics/axt-verify/cmd/axt-verify@latest
```

The result is a single Go binary that you run on your own infrastructure. It checks your organization's transparency log, the signed, append-only record of Access Transparency events served through the Compliance API, so you can confirm that no event was removed or altered after it was committed. The transparency log is in beta, and its endpoints and response shapes can change during that period.